**From raw bytes to a `document` block**

Getting a PDF from disk into a Claude request inline takes three moves in Python: read the bytes, base64-encode them, and decode the result as UTF-8 text. Open the file with `"rb"` so that `f.read()` returns bytes. For a remote file, `httpx2.get(pdf_url, follow_redirects=True).content` provides them instead.

```python
import base64

with open("report.pdf", "rb") as f:
    raw = f.read()

block = {
    "type": "document",
    "source": {
        "type": "base64",
        "media_type": "application/pdf",
        "data": base64.standard_b64encode(raw).decode("utf-8"),
    },
}
```

The final string is the value of the `data` field.